**Decision guide: move the call or trust the organization**

This guide is for Claude Managed Agents (beta, header `managed-agents-2026-04-01`) when code in a cloud sandbox with `limited` networking calls the Claude API. The API refuses some calls from such sandboxes, and there are two responses to consider, in a fixed order.

**Can the call be made outside the sandbox?** If so, move it. Relocation is the standard way to keep a restricted call working.

**Is the call stuck inside the sandbox?** Then check whether you can trust the Claude organization that owns its credential. The restrictions distinguish the session's organization, which runs the session, from any other Claude organization. Access tokens and API keys from organizations you trust are not counted in the second group.

**Does the call trigger a Claude Code routine?** That is the exception to trust. For such a call, a trusted organization's key or token still counts as another organization's.

**Does the call fail for every organization?** Some do, such as deleting a memory store, which fails even with the session organization's own key. Trust changes only whether a credential counts as another organization's, so it does not address that kind of call.

**Would a token avoid the problem?** Presenting something other than an API key is not a dependable way out. Claude API access tokens, along with other Claude credentials, can fail on the same restricted calls.

**How soon?** The API goes on accepting many of these calls before December 14, 2026, including Messages API calls with a key from a company's second organization. Finish the move before that day.